**Repository selection in Claude Tag**

Repository selection in Claude Tag depends on your request. If the Slack message names no repository, Claude chooses one from the channel's grants, meaning the repositories allowed for that channel, and the choice may not be the one you meant. To correct it, start a new thread and name the right repository in the first message:

```
in acme/data-pipeline, fix the failing import
```

Doing this from the start also prevents the mix-up.